**I assumed Code Review comes with every paid Claude plan and only hunts for ordinary bugs. Is that right?**

Neither part is. Code Review is available on Team and Enterprise plans, and it covers security as well as correctness. In Claude Code's set of security tools it is the pull-request layer: it runs a multi-agent review, with several agents examining the change, and it does so with full codebase context. Don't confuse it with the Claude Security plugin, which is a separate tool for deep vulnerability scans and can run its own scan of a pull request's changes through a GitHub Actions job.